A user who asks "how far along is the audit?" in the middle of a large multi-agent job can get an answer from the main thread of a Claude Managed Agents (beta) session. That thread is available for conversation and can look in on one or several background jobs to describe their progress. The availability comes from dynamic workflows, programs written by Claude that coordinate the agents and pass their context and results along without Claude's direct involvement.